Every morning a finance assistant at a furniture retailer clicks through one screen for refunds, another for settlements and a third for reports. He wants to see all of this merchant information without hopping between windows.

The Cashfree connector on the Claude marketplace addresses that problem for businesses that use Cashfree. According to its listing, the connector gives Claude access to merchant dashboard data, including payments, orders, refunds, settlements, payouts, payment links, reconciliation reports, transaction activity and workflows. The listing says this data can be reached "instantly" and "without jumping between tools or dashboards".

The method is conversation. The assistant connects Claude with Cashfree through the "Add to Claude" button at claude.com/marketplace/plugins/cashfree. He then asks about yesterday's refunds or recent transaction activity in plain language, in one chat, rather than opening a separate dashboard view for each kind of record.